iHatePosting is a plugin listed in the Claude marketplace. Its maker is Parag Hasmukhbhai Gajera, and its listing describes it as a social media automation skill for the iHatePosting CLI. The plugin and that command-line interface share the same name, so the two are worth keeping apart: the CLI is the tool, and the plugin is the skill written for that tool.